To check which credentials a Claude Tag Bundle gives Claude in Slack, retrieving the Bundle with Get Bundle is not enough, since that response leaves out what the Bundle grants. A different beta endpoint of the Claude API returns the credentials, and no secret appears in what it sends back. That endpoint is List Bundle Credentials.